Precedent shows what a product has done before, but fit depends on where a pattern is going. Claude takes fit into account in a pattern consistency audit in Claude Cowork when it is given a screenshot of the destination. The audit can also reach beyond one reuse decision and feed the design-system roadmap. That happens when the prompt includes "if I should reuse one, list which other surfaces should migrate to it too", the request for a consolidation plan.